**Disabling `web_search` and `web_fetch` on a downstream subagent (Claude Managed Agents)**

Setting `"enabled": False` on `web_search` and `web_fetch` removes web access from an agent in the Claude Managed Agents beta. On a downstream subagent such as a lesson writer, this keeps the output grounded in the vetted findings that the coordinator passes along rather than in whatever a fresh search returns. In the Anthropic Python SDK, the `tools` argument of `client.beta.agents.create` looks like this:

```python
tools=[
    {
        "type": "agent_toolset_20260401",
        "configs": [
            {"name": "web_search", "enabled": False},
            {"name": "web_fetch", "enabled": False},
        ],
    }
]
```